**Briefing: the Jasper plugin for Claude**

Jasper is one of the plugins listed in the Claude Marketplace on claude.com. Its entry carries the tagline "Keep every Claude session on-brand" and an "Add to Claude" link.

**What the plugin says it brings.** According to the listing, the plugin carries a user's material from Jasper into Claude. That material falls into five kinds:

- brand voices
- audiences
- style guides
- knowledge, supplied as context
- product details

Alongside these, the listing names agents for two purposes, GEO and multi-language translation.

**The argument the listing makes.** Jasper is presented as an alternative to two other ways of giving Claude brand information, namely PDFs and isolated skill.md files. In the listing's words: "Instead of relying on PDFs or isolated skill.md files, Jasper brings your brand, knowledge, and guardrails into Claude, so every output is on-brand and grounded in your business."

**How to read that claim.** The promise that every output is on-brand and grounded in the business is the listing's own description of the plugin. It has two parts. The first concerns inputs, which are the company's brand, its knowledge and its guardrails. The second concerns the result, which is output that matches the brand and rests on the business. The tagline repeats the second part in shorter form by applying "on-brand" to every Claude session.